"Tone Calibration by Context" is a table in the formats guide of the Common Room plugin's compose-outreach skill that pairs each outreach situation with a tone and an approach. For an inbound lead, a trial user or an active community member, the tone is warm, helpful and collaborative, and the message leads with their activity and offers help. For cold outreach, where there is no prior relationship, the tone is professional, respectful and brief, and the message leads with the signal and is direct about why now.